**Office hours transcript: is batch processing worth adding after caching?**

*Student:* My product on the Claude API has a nightly job that tags new catalog entries, a chat assistant, and a Managed Agents session that does research. Prompt caching is already on. Does batching add anything?

*Instructor:* For the nightly job, yes. Among the levers that cut cost without cutting quality, caching is the biggest for unattended agent work and batch processing is next, at 50% off.

*Student:* Half off the uncached tokens, I assume.

*Instructor:* Half off all of them. Cache writes and cache reads are discounted along with everything else in the request, so the two discounts stack. One caution for your estimate: requests in a batch run concurrently, and cache hits among them are best-effort. Don't count on a hit for every request.

*Student:* Then the chat assistant should go in too.

*Instructor:* No. Batch results come back asynchronously within 24 hours, and those 24 hours are an expiry, not an SLA. A person waiting for a reply needs a synchronous request. Batches belong to evaluation runs, backfills and scheduled jobs like your tagger.

*Student:* Nobody watches the research session while it runs. That one qualifies, surely?

*Instructor:* It is unattended, but batch processing isn't available for Managed Agents sessions. Of your three workloads, the tagger is the one that moves. The current mechanics and availability are on the Batch Processing documentation page, so read it before you build.